A developer at an architecture firm built a building-spec search tool on Claude Platform, starting from an individual account tied to a personal email address. The firm now wants Anthropic's safeguards program, and he wonders whether he can apply from that account.

He can't, because an individual account isn't able to apply for Enterprise Frontier Safeguards (EFS, in beta). On Claude Platform, the person submitting the application in the Verification Portal, Anthropic's site for applying to programs, needs all of the following:

- the Organization Admin role in the organization that applies
- the Organization Admin role in every organization already linked to it in the portal
- a sign-in that uses a work email address on the company's domain

The firm should have someone who meets these conditions apply from the organization where it plans to use EFS.